Two teams in the same organization work with files on Claude Platform: one runs a bulk upload while the other lists and retrieves what is already stored. Their calls count toward one shared total, as would any downloads or deletes. The organization's Messages API rate limits are a separate matter. The shared total is the per-organization request limit of the Files API.